**`client.Beta.Organization.Webhooks` (Anthropic Go SDK, beta)**

`client.Beta.Organization.Webhooks` is the beta service of the Anthropic Go SDK that manages organization webhook endpoints. Every request it makes goes to /v1/organizations/webhooks or a path below it. It has six methods: `New` creates an endpoint, `Get` reads one, `Update` changes one, `List` lists them, `Delete` removes one, and `RegenerateSigningSecret` regenerates an endpoint's signing secret.

```go
client.Beta.Organization.Webhooks.New(ctx, newParams)
client.Beta.Organization.Webhooks.Get(ctx, webhookEndpointID, getQuery)
client.Beta.Organization.Webhooks.Update(ctx, webhookEndpointID, updateParams)
client.Beta.Organization.Webhooks.List(ctx, listParams)
client.Beta.Organization.Webhooks.Delete(ctx, webhookEndpointID, deleteBody)
client.Beta.Organization.Webhooks.RegenerateSigningSecret(ctx, webhookEndpointID, regenerateBody)
```